**Q: Does `"amount": "2500"` on a Claude Managed Agents session mean a $2,500 cap? That seems a lot for my workflow-enabled coordinator.**

It means $25. The budget amount is a string in cents, so `"2500"` is $25 and `"500"` is $5. Setting one is the right move for your case: when a coordinator agent has dynamic workflows on, its session should be given a budget. Workflows are on by default for the `multiagent_20261001` type, so this applies unless you set `workflows` to `{"type": "disabled"}`. With the Python SDK (Managed Agents is in beta):

```python
session = client.beta.sessions.create(
    agent=orchestrator.id,
    environment_id=env.id,
    async_tools={"type": "enabled"},
    budget={"type": "limit", "max_list_cost": {"amount": "2500", "currency": "USD"}},
)
```

The budget belongs to the `sessions.create()` call, while the workflow setting belongs to the agent's `multiagent` block.